Given a known URL, an agent needs to pull down its content; given only a question, it needs to search the web. The Claude Managed Agents beta covers the first job with `web_fetch` and the second with `web_search`, both part of the built-in toolset. Check the platform before relying on them, since both tools are unavailable on Amazon Bedrock. For search on Bedrock, the option is Amazon Bedrock AgentCore Gateway, which gives the agent access to AWS's Web Search Tool.